**I like grouping images by project. Can the Unsplash plugin in Claude make and change collections, or can it only look things up?**

It can make and change them. The Unsplash plugin in the Claude marketplace lists six tools for managing collections. Two of them create a collection: `create_collection` and `create_collection_from_bookmarks`. For an existing collection there are `update_collection` and `delete_collection`. The contents of a collection are handled by `add_asset_to_collection` and `delete_asset_from_collection`, which add an asset to a collection and remove one from it.